**The `anthropic-version` header on Update Workspace Member**

`anthropic-version` is a request header accepted by Update Workspace Member, the beta Claude API endpoint that changes a User's role in a Workspace. The header takes a string and is optional on this endpoint. Anthropic's example curl request for the endpoint includes it with the value `2026-10-21`:

```bash
-H 'anthropic-version: 2026-10-21'
```